Every request, whichever customer it comes from, is covered once it runs in a workspace with the safeguards turned on. That is how Enterprise Frontier Safeguards (EFS) applies to Claude traffic, including traffic from customers to whom you offer EFS in beta. To encrypt the data of such a workspace with a key that you or the customer holds, there is an optional addition called a customer-managed key.